**Q: If I switch on privacy mode in Claude's Personal Finance, everything on that screen is hidden, my conversations included, right?**

No. Privacy mode in Claude's Personal Finance, which is in beta, hides your balances, but your chats aren't hidden. The Claude changelog entry of December 18, 2026 says so directly: "Privacy mode now hides your balances in Personal Finance, though your chats aren't hidden." So a person looking over your shoulder would not see the balance figures with privacy mode on, but could still read a chat that you have open.